`agent.mcp_elicitation` is an event in Claude Managed Agents on Amazon Bedrock (beta) that means an MCP (Model Context Protocol) server needs a person to act before it can finish a tool call. Signing in or giving consent at a link are examples. MCP's term for such a request is an elicitation. The person meant is the one who signed in through an identity provider and created the session, recorded as the `person_actor` in the session's `created_by`. The event's object type is `BetaManagedAgentsBedrockAgentMCPElicitationEvent`.